**I assumed the webinar "How to control costs and show ROI for Claude Code on Google Cloud" was a business talk with no real setup in it. Am I right?**

That assumption is mistaken, because the webinar is technical and begins with configuration. The presenters of "How to control costs and show ROI for Claude Code on Google Cloud" configure the Claude apps gateway on Google Cloud, which is the component used in the session to govern spend and access. The business material follows from that setup. The gateway produces data, and the webinar then shows how to turn that data into "a business case that holds up under scrutiny."